**My `marketplace.json` sits inside `.claude-plugin/`, so I assumed my plugin's `source` should be `../plugins/my-first-plugin` to climb out of that folder. Is that right for Claude Code?**

No. Relative `source` paths in a Claude Code marketplace entry don't start from the folder holding `marketplace.json`. They start from the marketplace root, meaning the directory that contains `.claude-plugin/`. If your marketplace is `my-marketplace/` and the plugin was copied to `my-marketplace/plugins/my-first-plugin`, the entry looks like this:

```json
{
  "name": "my-first-plugin",
  "source": "./plugins/my-first-plugin"
}
```

Because the path never begins inside `.claude-plugin/`, there is nothing to climb out of, and you shouldn't use `..`. A path containing `..` is reported as invalid when you run `claude plugin validate` on the marketplace directory.